**How the Sentry triage agent finds and ranks issues**

The Sentry triage agent, a scheduled Claude Managed Agent in `managed-agents/sentry` of anthropics/claude-quickstarts, begins each run by searching the selected Sentry project for unresolved issues seen in the last 24 hours. For the highest-impact candidates, it pulls representative events, stack traces, and release and trace context. It then classifies each issue as new, regression, escalating or ongoing, and ranks the issues by the number of users affected.